**Design note: separate throttles for separate Claude API limits**

Our service calls several Claude Platform APIs. One global request counter would be wrong, because these APIs don't all draw on the Messages API rate limits. The client keeps one throttle per pool.

**Claude Managed Agents.** These endpoints are limited per organization, apart from the Messages API. Create endpoints, such as those for agents, sessions, and environments, permit 300 requests per minute. Read endpoints, such as retrieve, list, and stream, permit 1,200 requests per minute. We give creates and reads a throttle each.

**Files API.** This API has a single per-organization limit that upload, list, retrieve, download, and delete all share. It is independent of the Messages API limits. One throttle covers all five operations, since heavy downloading uses the same allowance as uploading.

**Fast mode.** Requests with `speed: "fast"` fall under their own rate limits, separate from standard ones, on every model that has fast mode. Going over returns a 429 with a `retry-after` header. The throttle follows usage through the `anthropic-fast-*` response headers, and operators can see the limits on the Rate limits page in the Claude Console.

**Message Batches API.** The submitter tracks both a requests per minute limit and the number of batch requests in the processing queue. If we outgrow the Scale tier's batch limits, the route to Custom tier limits is contacting sales from the Console's Rate limits page. Organizations on Claude Platform on AWS or Claude Models on Google Cloud (Anthropic managed) use that page's **Request higher limits** button when it is shown.